One service sometimes has to make Claude API requests in several workspaces of the same Claude Platform organization. A Developer API key scoped to one workspace can't do that, because its access ends at that workspace's resources. The other available scope fits: with a key scoped to the organization, every request includes a workspace ID header that selects which workspace to use.